A new administrator at a logistics firm is drawing a map of what belongs to what in the company's Anthropic account. He has placed the encryption key settings inside the box for a single team's workspace, and a colleague tells him that the picture is wrong.

In the Claude API, those settings are an external key: a CMEK (customer-managed encryption key) config that belongs to the caller's organization. Configs are scoped to the organization, and workspaces attach to a config. His map should therefore show the config at the organization level, with a line from each workspace that references it.

The path of the beta Update External Key endpoint reflects this scope: `POST /v1/organizations/external_keys/{external_key_id}`. The attachment has a consequence. After any workspace references a config, its provider fields become effectively immutable, since existing encrypted data needs the config for decryption.